A student starting a Windows video project in C# wants a sample arrangement of projects before she opens her editor. The Zoom plugin in Anthropic's knowledge-work-plugins repository shows one in its guide "SDK Wrappers and GUI Integration": the `videosdk-windows-dotnet-quickstart` layout.

At the top level are the Visual Studio solution `ZoomVideoSDK.CSharp.sln`, a `config.json` for runtime configuration, and an `sdk/` folder for the Zoom SDK files. Three projects follow:

- `ZoomVideoSDK.Wrapper`, the C++/CLI wrapper project, with `ZoomVideoSDK.Wrapper.vcxproj`, `ZoomSDKManager.h` and `ZoomSDKManager.cpp`.
- `ZoomVideoSDK.WinForms`, a C# WinForms app, with `MainForm.cs` and `ZoomSDKInterop.cs`.
- `ZoomVideoSDK.WPF`, a C# WPF app, with `MainWindow.xaml` and `MainWindow.xaml.cs`.

The wrapper project is there because the native Zoom SDKs are written in C++, and C# needs a wrapper to use them. If she prefers WPF, her window code goes in `ZoomVideoSDK.WPF`.